**Q: My understanding is that an admin connects Productive to Claude once for the whole team, and that covers all of our Productive organizations. Right?**

That is mistaken on both counts. With the Productive connector for Claude, each user connects individually with their own Productive login, and the connection authorizes access only to that account. A connection is also limited in scope: one connection covers one Productive organization at a time. Productive's listing on the Claude marketplace sets out these rules under access and security, and it also says that Claude respects the same permissions the user has in the Productive app.